**Python SDK, federated auth to Claude, no env vars. Which argument takes the rule and service account IDs?**

Use `credentials`. Wrap the Workload Identity Federation settings in `WorkloadIdentityCredentials`, and point `IdentityTokenFile` at the file that holds the JWT from your identity provider:

```python
from anthropic import Anthropic, WorkloadIdentityCredentials, IdentityTokenFile

client = Anthropic(
    credentials=WorkloadIdentityCredentials(
        identity_token_provider=IdentityTokenFile(
            "/var/run/secrets/anthropic.com/token"
        ),
        federation_rule_id="fdrl_...",
        organization_id="00000000-0000-0000-0000-000000000000",
        service_account_id="svac_...",
        workspace_id="wrkspc_...",
    ),
)

message = client.messages.create(
    model="claude-opus-5-6",
    max_tokens=1024,
    messages=[{"role": "user", "content": "Hello, Claude"}],
)
```

Replace the placeholders with your own federation rule, organization, service account, and workspace IDs. The client carries no API key, and `client.messages.create` is called in the ordinary way. The Anthropic Python SDK exchanges the JWT for an access token and refreshes that token for you.